**Q: I gave the launch-your-agent interview several example tasks with known answers. My understanding is that only the first one gets used for the initial run. Correct?**

That is correct. In Anthropic's launch-your-agent skill for Claude Code, the eval cases gathered during the interview are collected into the `evals/` folder, with one folder per test case holding an input and an expected result or known-good artifact. Case 1 becomes the input for the v0 run, the first launch of your agent on Claude Managed Agents. The remaining cases are held back, and they are run later with `run-evals.sh` once a version of the agent passes.